At a media company, a security lead notices that whether an editor's AI tool can reach the ad-sales system depends only on whether that editor clicked approve. He wants company policy to make that call.

The ad-sales system is exposed as a Model Context Protocol (MCP) server, so MCP's Enterprise-Managed Authorization extension applies. Under the extension, the organization's identity provider (IdP), the system employees sign in through, becomes the authoritative decision-maker. It controls which MCP servers employees can access and under what conditions, and it grants or denies access according to organizational policy.

In practice, his administrators set the policy for the ad-sales server in their existing identity management tools. When an editor's MCP client asks for access, the IdP evaluates that policy before it issues a token, so the outcome follows company rules and no longer an individual's approval.